**Q: Subagent stall timeout in Claude Code. It's a fixed 10 minutes, right?**

Ten minutes is the default, but it is not fixed. The environment variable `CLAUDE_ASYNC_AGENT_STALL_TIMEOUT_MS` sets the stall timeout for subagents in milliseconds, and its default is `600000`. On Claude Code v2.1.286 or later the same timeout also covers workflow agents.

```bash
export CLAUDE_ASYNC_AGENT_STALL_TIMEOUT_MS="1200000"
claude
```

This example allows 20 minutes. The default itself can also move: if you raise `CLAUDE_STREAM_IDLE_TIMEOUT_MS` while the stream watchdog is on, the default stall timeout rises with it. The stream watchdog is the mechanism that aborts a long silent pause in a streaming response.